**Keeping an older C# project on the tryAGI client**

Suppose a C# application was written against the tryAGI community client when it was published as `Anthropic` 3.X or earlier, and its maintainers want to stay with that client. The `Anthropic` name no longer leads there in new versions: from version 10 up it delivers the official Anthropic SDK for C#. The fix is to update the project's package reference so that it names `tryAGI.Anthropic`.